**Architecture board questionnaire: Claude Enterprise MCP tunnel**

System under review: an MCP tunnel that connects claude.ai to our private Model Context Protocol (MCP) servers.

**Which side starts the connection?**
Ours. The tunnel client, `tunnel-client`, runs inside our network, dials out to Anthropic and holds the connection open.

**What path does a request take?**
A member uses the connector in claude.ai. Claude's encrypted request goes through the tunnel client to the proxy, `mcp-proxy`, which decrypts it and forwards it to the MCP server. The response retraces those hops.

**Which credentials exist?**
There are four tunnel credentials: a connect token, a setup token, a certificate authority (CA) and the proxy's server certificate. The tokens have separate jobs. `tunnel-client` opens its outbound connections with the connect token, while the `setup` component uses the setup token to add the CA to the tunnel.

**Can another organization use our tunnel?**
No. A tunnel serves only the organization that created it.

**Does the tunnel authenticate callers?**
It does not, so each MCP server behind it should require OAuth. Where the authorization server is also private, OAuth sign-in can be set up through the tunnel.

**Do credentials last indefinitely?**
Tokens and certificates expire, and we need to track their expiry dates.

**Does a staff departure invalidate a token?**
No. A token keeps working after the person who created or deployed it has gone. We replace any connect token that the person handled. For a setup token, an Owner (a member with the Owner or Primary Owner role) revokes it, and we then check the tunnel's CAs.